Credentials change between configuring storage and adding the first end customer. A platform setting up Enterprise Frontier Safeguards (EFS, a beta feature) on Claude Models on Google Cloud (Google managed) makes onboarding calls either signed in to its default workspace through the `ant` CLI or with another credential for onboarding calls. Before that sign-in, it clears out the admin session from the storage step, which means two actions: leaving the CLI's admin profile and unsetting the `ANTHROPIC_AUTH_TOKEN` environment variable.